**How to contest an organization hold in Claude**

*Org paused for "unusual activity." My personal Claude account is fine. How do I get someone at Anthropic to recheck it?*

Log in to your Claude account and look at the restricted account screen, which lists every organization of yours that's on hold. Find the affected organization and click "Request a review" on it. Doing so asks Anthropic's Safeguards team to take another look at that organization. This button is for your situation, where your own account is in good standing but an organization you belong to has been paused. A wrongly suspended or terminated account is handled differently, through the appeal form you reach after logging in at claude.ai with the banned account.